**I just became a parent admin for Claude. Where do I change our SAML connection and get our directory syncing?**

Both are on the Identity providers page of the parent organization console at admin.claude.com, part of centralized management (beta, Enterprise plans). The page lists each single sign-on (SSO) and SCIM configuration with its sign-in status, directory sync status, and domains. SCIM provisions users and groups from your identity provider.

Open a configuration. "Manage SSO" launches the setup portal, where you review or change the SAML or OIDC connection. Below that button, you choose who can sign in with the provider and whether it's shown on the sign-in page. "Set up directory sync" opens the setup portal to connect SCIM. Once SCIM is connected, "Resync now" pulls the latest directory changes.